A product manager wants to find the calls where a feature was discussed and then pull up the materials attached to each one. The search works, but the second step fails with a permissions problem, and he wonders why one login is not enough for both.

On the Zoom MCP server, used by the partner-built Zoom plugin for Claude, these two tools require different scopes, which are permissions carried by the access token. The plugin's troubleshooting guide lists the server-required scopes:

- `search_meetings` requires `meeting:read:search`.
- `get_meeting_assets` requires `meeting:read:assets`.

His search succeeded and the retrieval failed on scope, so `meeting:read:assets` is the one to check. Had the search itself failed on scope, the permission to look for would be `meeting:read:search`. A token meant for both tools needs both scopes.